The AI Companion guide for the Zoom Meeting SDK on Windows is a file in the partner-built Zoom plugin for Claude, kept in Anthropic's knowledge-work-plugins repository on GitHub. Its summary table lists three AI Companion features by identifier: `SMART_SUMMARY`, `QUERY` and `SMART_RECORDING`. Each row gives the feature a short description and names the asset that it generates. The guide lists three requirements for AI Companion features: the feature must be enabled in Zoom account settings, host privileges are needed to start it, and the meeting must be in progress (`MEETING_STATUS_INMEETING`).